Suppose the same setting for the Claude Office add-in is given in the manifest, on the user's Azure AD account as an extension attribute, and in the response of an admin-hosted bootstrap endpoint. The bootstrap value is the one that applies. Without it, the user's attribute would win over the manifest param. That order is the add-in's config precedence. Values stored as extension attributes also face a size cap of 256 characters.